Lucia, hiring an office coordinator for her moving company, has 0 to 3 ratings on each weighted requirement and a few items she couldn't judge. She needs one comparable number per person.

The hiring-screener skill in Anthropic's Small Business plugin uses one formula for every candidate:

```
weighted = sum(score ÷ 3 × weight) over scored criteria
```

Each scored criterion contributes score ÷ 3 of its weight, so a 3 earns the full weight, a 2 earns two-thirds, a 1 earns one-third and a 0 earns none. A dash, which marks a criterion that cannot be assessed from what was submitted, is excluded from both numerator and denominator. It earns no points and its weight leaves the total, which keeps a missing fact from acting like a zero. Lucia's result for each applicant is reported as a percentage of the weight actually assessed, along with how much weight that was.